**A single mission swallowed by its program**

While preparing an exhibit timeline, a museum curator sees that facts about one flight are now attached to the whole program it belonged to. Her graph looks tidier, but the individual mission no longer has a node.

This is over-merging, one of two failure modes of Claude-driven entity resolution named in the Claude Cookbook knowledge graph guide. Entity resolution asks Claude (`claude-sonnet-5-5` in the guide) to cluster names using short descriptions. When descriptions overlap, a specific mission like "Gemini 12" may get folded into the broader "Project Gemini".

The other failure mode is a name left out of every cluster. A dropped name loses a node, while over-merging loses precision. The curator should spot-check for both by reading the printed list of canonical names and aliases, looking for specific items listed under broad ones and for names that are missing.